Deciding what to send next to a stopped Claude Managed Agents session starts with reading its `stop_reason`, which explains why the agent quit working. The agent could be blocked on a `user.tool_confirmation` or a `user.custom_tool_result`, ready for a fresh `user.message`, or held because the session reached its budget cap. The status value alone cannot separate these cases, since every one of them is reported under the same status: `idle`.